**Checking whether caching is working**

To see how well prompt caching performs on the Claude API, compare how many input tokens were written to the cache, how many were read from it, and how many fell after the last breakpoint. A regular response reports these counts in its `usage` object, and a streamed response delivers them in the `message_start` event. In the Python SDK, where `response` is the result of `client.messages.create`, this line displays them:

```python
print(response.usage.model_dump_json())
```

The fields to read are `cache_creation_input_tokens` for writes, `cache_read_input_tokens` for reads and `input_tokens` for the remainder.